> Could someone show how the idle handling looks in Python when an agent uses workflow runs? I keep exiting too early or hanging.

For Claude Managed Agents (beta), branch on `event.stop_reason.type`. Here `open_runs` holds the runs created but not yet ended:

```python
for event in stream:
    match event.type:
        case "session.status_idle":
            stop_reason = event.stop_reason
            match stop_reason.type:
                case "end_turn":
                    if not open_runs:
                        break
                case "requires_action":
                    pass
                case _:
                    print(f"Session idle: {stop_reason.type}")
                    break
        case "session.status_terminated":
            break
```

An `end_turn` exits only when no run is open, which cures the early exit. On `requires_action` the loop keeps reading. Every other reason, such as `budget_reached`, `retries_exhausted`, or `refusal`, gets printed before the break, and you write the real handling for those. The separate `session.status_terminated` case ends the loop when the session terminates.